A theater company on Claude Enterprise posts a weekly summary in its staff channel of which connectors are in use and which ones colleagues have asked for. A developer compiles it manually and wants a read-only script instead.

From December 9, 2026, a Compliance Access Key with the `read:compliance_org_data` scope could read an organization's connectors and connector requests through the Admin API's Connectors API. The Connectors API was in beta for Claude Enterprise organizations, which includes the theater. The script authenticates with such a key and reads both the connectors and the requests.

For a line about recent decisions, the script can add a second data source. The Compliance API Activity Feed records the approvals, denials, and blocks that Enterprise Admin API keys make, so decisions made with those keys can be pulled from there.